The working directory decides which tunnel install is taken down on a Docker Compose host. While a Claude Enterprise MCP tunnel with the banner "This is a beta tunnel" is being replaced, the new install lives in the `mcp-tunnel-3` directory, and a removal command run there affects it. Change to the old install's directory for the shutdown, and afterward take the old renewal job off the host's schedule. The shutdown command itself is `docker compose down`.